Two memberships are enough, by default, to edit the instructions Claude follows in a Slack channel: being in the channel and belonging to the Claude organization. A person with both can use the **Configure** link in the footer of a Claude reply. An admin who wants to change this opens the **Slack** page, a workspace's page or a channel's page in Claude Tag admin settings, selects **Advanced**, and looks under **Channels** for **Channel member edits**.